**How can a bug in one tool break a different tool's call when I resume the chat?**

It happens through lost results. Picture a Messages API loop for Claude's async tools in which a background test run has just finished, so its late result (the final output, sent after the initial running result) is ready to go out. In that same turn, another tool raises an error that ends the loop. Claude's response is lost, and the pending late result goes with it. The test call is therefore left in the `running` state, and sending the conversation again can return the `unexpected tool_use_id` error.

To prevent this, catch the error from a failing quick tool, or from a slow tool that can't start, and answer that call with a `failed` result so the loop continues.